A higher cost reading for a new prompt variant of a Claude app may be no more than run-to-run variation. In one measured prompt cleanup, the cleaned versions sat within the range that the unchanged configuration produced on its own, which ruled out any claim that they were more expensive. What held up was that they had completely missed their pre-registered cost interval, the range predicted in advance. The baseline that separates noise from finding is the incumbent's identical-config cost spread.